# Decision guide: is the Claude Code Migration Kit ready to use on your repo?

The Claude Code Migration Kit is a starter kit for large-scale language migrations with Claude Code, published alongside the blog post "How Anthropic runs large-scale code migrations with Claude Code". Four questions come before any translation.

**Can you work without maintainer support?** The repository is reference code, not actively maintained, and nobody monitors its issues or PRs.

**Should you migrate at all?** Paste `prompts/00-feasibility.md`, placeholders filled, into Claude Code in your repo. Its read-only report gives the case for leaving, a sketch of the six steps for your repo, a verdict, and three committed calls: structure-preserving or redesign, what verification costs, and whether your tests survive. "Don't migrate" is a valid outcome, and nothing else in the kit matters until the report says go. On a go, prompts `01`–`06` follow in order, one gate at a time.

**Are you preserving structure or redesigning?**
- *Same architecture, same data structures, new language:* this is the kit's default, because it is mechanical enough to template.
- *Redesigning as you migrate:* parts of the kit change, and one part becomes invalid.

**Do you have a judge?** A judge checks whether the migrated code behaves correctly, and the kit requires one before Step 1. In the README's words, "No judge, no exit condition."
- *Your tests hit the public surface, or already live in a third language:* that suite is the judge, and it carries into Step 6.
- *Your tests import internals that die with the old language:* use `prompts/00b-judge-setup.md` to build a portable parity harness, and validate it against both the original and deliberately broken code before translating.